# Worked example: leaving Claude Code running on a long refactor

Priya uses Claude Code on a Linux laptop and wants a long refactor to continue in auto mode while she is away from her desk. She works through three questions.

**Does isolation matter here?** Yes. It limits the files a session can change and what the session can reach on the network, and it counts most when prompts are few or nobody is watching. Auto mode swaps the permission prompt for a classifier that reviews actions. That classifier is a per-action control and forms no boundary around the session. A boundary is therefore not required as it would be with `--dangerously-skip-permissions`, but it gives her unattended run defense in depth, so she decides to add one.

**Which of the six environments fits?** The list is the built-in sandboxed Bash tool, the sandbox runtime, a dev container, a custom container, a virtual machine, and cloud sessions. She sets aside the Bash tool because, used alone, it constrains only shell commands. Her laptop has no Docker, which rules out both containers, and a VM means high setup effort. A cloud session would need a Claude subscription and mainly suits a device with no local setup, while her project is already on the laptop. She picks the sandbox runtime, a beta research preview that encloses the whole Claude Code process with low setup effort.

**What stays the same?** The data going to the model. Her prompts and every file Claude reads during the refactor travel to the Anthropic API, or to a configured provider, exactly as they would with no sandbox.